**Q: If I connect Claude to Intralinks DealCentre AI, it gets to see the whole data room, including folders I can't open myself, doesn't it?**

No. According to the Intralinks DealCentre AI listing on the Claude marketplace, every MCP (Model Context Protocol) tool call is scoped to only the documents that the authenticated user is already permissioned to see in the platform. A document you have no permission for in DealCentre is therefore outside what Claude's tool calls can return on your behalf. The listing also gives its reason: the AI capabilities are embedded natively in DealCentre, Intralinks' dealmaking platform, and are not layered on as a separate integration.